**Claude Tag commands that accept arguments**

`!fast`, `!feedback`, `!fork`, and `!scheduled` are the Claude Tag commands that can have something after them. Each accepts a different kind of input:

- `!fast` runs alone or with `on` or `off`. Any other text makes the message an ordinary prompt.
- `!feedback` and `!fork` accept text after the command.
- `!scheduled` accepts a channel mention or a channel ID.

For example:

```text
@Claude !fast off
```

The other commands, including `!help` and `!restart`, must be sent with nothing after them.